**I tried passing the invitee's email address to the Claude API's Get Invite endpoint. Isn't that how you identify an invite?**

No, the lookup goes by the invite's ID. Get Invite, a beta organization endpoint of the Claude API, takes exactly one path parameter, `invite_id`. It is a string that holds the ID of the Invite you want to retrieve, and it fills the last segment of `GET /v1/organizations/invites/{invite_id}`.

An invite ID looks like `invite_015gWxCN9Hfg2QhZwTK7Mdeu` in the example response. The email address appears in that response as the `email` field, so it is something you read back from the call. Replace the email in your URL with the invite ID and send the request again.